**Q: For my test plan: what does the Safety Cases API return if Anthropic never stored a copy of the flagged message? Google Cloud, Anthropic managed.**

Plan for two outcomes. On Claude Models on Google Cloud (Anthropic managed), and equally on Claude Platform on AWS, reading a flagged message that has no stored copy can produce either a 404 error or a response with no content.

In the no-content case, `details.content` is `null`, `details.model` can be `null` too, and `details.content_unavailable_reason.type` gives the reason. The value `not_captured` means no copy was stored. A 404 doesn't prove that the copy is missing, because it has other possible causes and can be temporary. When a read returns no content, investigate with your own logs.